**Can I store just Sealed Safety Data in my own bucket for now and skip Transcripts and Safety Cases?**

On Claude Platform, yes, provided the option is available to you. For a workspace using Enterprise Frontier Safeguards (EFS, beta), open its **Data retention** page in the Claude Console. Select your customer-owned bucket under **Sealed Safety Data storage**. Under **Safety Case and Transcript storage**, pick **Not copied to your storage**, then save. That saves only the Sealed Safety Data setting. The page might not offer **Not copied to your storage**, and in that case you should contact your Anthropic account team.